**Reviewer's checklist for a model built with the dcf-model skill**

Anthropic's anthropics/financial-services repository says its agents draft work product for a qualified professional to review. These checks follow rules that its dcf-model skill (DCF Model Builder) sets for Claude when it builds a discounted cash flow workbook.

- [ ] **Terminal value share.** Compare terminal value, the value beyond the forecast years, with enterprise value. The skill expects 50-70%. Above 75%, the model may lean too heavily on terminal assumptions. Below 40%, those assumptions should be examined for being too conservative.
- [ ] **Share count.** The implied price per share should use diluted shares, which take in options, RSUs and convertible securities.
- [ ] **Other bridge items.** Between enterprise value and equity value, minority interests, pension liabilities and operating lease obligations should be adjusted for where applicable.
- [ ] **Three scenario blocks.** Bear Case, Base Case and Bull Case assumptions should each have their own block, with a merged section header and a complete set of DCF assumptions for every projection year.
- [ ] **Year headers.** Immediately below each block's title there must be a row naming the projection years (FY2025E, FY2026E, etc.). Without it, a reader cannot match a value to its year.
- [ ] **Sensitivity cells.** The tables should be plain 2D grids rather than Excel's "Data Table" feature. All 75 cells, which the skill says to populate programmatically using openpyxl, should contain a formula performing a full DCF recalculation for that combination of assumptions.